Leftover Docker volumes need manual cleanup when running the docker-memory self-hosted sandbox demo from Anthropic's claude-quickstarts repository. Of everything in a container, only `/workspace` survives, and it does so on a volume created for that session which nothing deletes automatically. Use `docker volume rm` on those belonging to dead sessions. They follow the naming pattern `shs-mem-ws-<session_id>`.